# The life of a vault credential, step by step

A vault on Claude Models on Google Cloud (Anthropic managed) holds credentials, and Google Cloud IAM defines seven permissions for vaults: `vaults.create`, `vaults.get`, `vaults.list`, `vaults.update`, `vaults.archive`, `vaults.delete` and `vaults.verify`. Four of them (`get`, `update`, `archive` and `verify`) authorize the routes under `/v1/vaults/{vault_id}/credentials`. Following one MCP OAuth credential from creation to removal shows which applies when.

1. **Store it.** `POST /v1/vaults/{vault_id}/credentials` needs `vaults.update`, not `vaults.create`.
2. **Check it.** `POST /v1/vaults/{vault_id}/credentials/{credential_id}/mcp_oauth_validate` checks a stored MCP OAuth credential. It needs `vaults.verify`, which authorizes no other route.
3. **Look it up.** `GET /v1/vaults/{vault_id}/credentials` and `GET /v1/vaults/{vault_id}/credentials/{credential_id}` need `vaults.get`. Neither response ever includes the credential's secret fields.
4. **Change it.** `POST /v1/vaults/{vault_id}/credentials/{credential_id}` falls under `vaults.update`.
5. **Retire it.** Archiving through `POST /v1/vaults/{vault_id}/credentials/{credential_id}/archive` needs `vaults.archive`. Removing it through `DELETE /v1/vaults/{vault_id}/credentials/{credential_id}` needs `vaults.update` rather than `vaults.delete`.

Steps 1, 4 and the delete in step 5 are three of the four routes that `vaults.update` authorizes. The fourth is `POST /v1/vaults/{vault_id}`, on the vault itself.

A caller with `roles/claude.viewer` can perform step 3 only. That caller sees which credentials a vault contains but cannot run the validation in step 2, because Viewer lacks `vaults.verify`. The `roles/claude.user` and `roles/claude.admin` roles cover all five steps.